# Export Cowork data in Claude Desktop

**Export Cowork data** is an option in Claude Desktop that lets you keep a copy of everything from Cowork tasks that stayed on your computer, the earlier tasks that ran locally instead of in the cloud. You select it when the Claude Desktop home shows a card about these tasks, so the option depends on that card appearing.